To have explanatory text appear in a Plugin's version history in claude.ai, a Claude Enterprise administrator can send it along with the files when creating the Plugin by API. The notes are saved with the version being uploaded and may run to 5,000 characters at most. In the Claude Plugins API's Create Plugin request, `POST /v1/organizations/plugins`, this text goes in the `release_notes` parameter, which can also be omitted.